**Tool runner: where the browser toolset's code executes**

The tool runner, the helper in the Claude Python and TypeScript SDKs that can run the agentic loop, executes the beta browser toolset inside the process of your API-calling code. `tool_result` (TypeScript: `toolResult`) does the same. Since that code belongs outside the browser's container, an isolated browser ends up with a filesystem that the toolset does not share. Handle it as a remote browser and apply the rules for remote and hosted browsers.